`MessageCreateParams.FromRawUnchecked()` in the C# SDK, like `body` in the TypeScript SDK, is how you add `user_profile_id` by hand on Amazon Bedrock `bedrock-runtime` with an earlier SDK version. That field attributes the request to an end customer. Both options overwrite the whole request body, so what you pass must be the complete request with the ID added:

```json
{
  "model": "<your model ID>",
  "max_tokens": 1024,
  "messages": [{"role": "user", "content": "Hello, Claude"}],
  "user_profile_id": "uprof_011CZkZCu8hGbp5mYRQgUmz9"
}
```